**Q: So my user clicks a contact in my MCP app widget, and now I want Claude to know about it. There's also some background state Claude should have, but I'd hate for it to fill up the chat. Same call for both?**

They take different calls on the `App` object from `@modelcontextprotocol/ext-apps`. For the click, use `app.sendMessage`, which injects a message into the conversation. The `build-mcp-app` skill (in the `mcp-server-dev` plugin) describes it as the typical "user picked something, tell Claude" path:

```js
app.sendMessage({
  role: "user",
  content: [{ type: "text", text: `Selected contact: ${contact.id}` }],
});
```

For the background state, use `app.updateModelContext({...})`. It updates the context silently, with no visible message, and is meant for state that Claude should know about but that shouldn't clutter the chat.